**Q: I was just made an Owner for our university's Claude for Education account. What should I read before touching any settings?**

Review three Claude Help Center (support.claude.com) articles before setting up the account:

1. "Important considerations before enabling single sign-on (SSO) and JIT/SCIM provisioning"
2. "Set up single sign-on (SSO)"
3. "Set up JIT or SCIM provisioning"

The considerations article matters because enforcing SSO affects people who already have Free, Pro, or Team accounts under their university email. Those who are added to your SSO application keep their existing accounts. Those who are not added can no longer reach those accounts once "Enforce SSO for Claude.ai" is enabled.